**Q: Odd one: `stop_reason` says `"tool_use"`, yet the block my Python code read from Claude's response was plain text. Is the response malformed?**

The response is valid. On the Claude Messages API, `response.content` is an array of blocks, and a response that stops for a tool call might contain text blocks before the `tool_use` block, which carries the tool name, `id` and `input`. Code that reads a fixed position can therefore pick up text instead of the call.

Select the block by its `type`:

```python
tool_use = next(block for block in response.content if block.type == "tool_use")
print(f"Tool: {tool_use.name}")
print(f"Input: {tool_use.input}")
```

This scan finds the call whether or not any text comes before it in the array.